Edit the server code, try each tool with different inputs, check that the tools work correctly together, and track down whatever breaks: this is an efficient cycle for building an MCP (Model Context Protocol) server in Python. The cycle can run without a full application setup because the Python MCP SDK includes a browser-based testing environment for it, the MCP Inspector.